`Request` objects, one per text, make up a bulk sentiment job for the Claude Message Batches API in Python. Each one wraps a `MessageCreateParamsNonStreaming` that names `claude-haiku-5-5` (Claude Haiku 5.5), sets `max_tokens=1024` and `output_config={"effort": "low"}`, and holds a single user message asking for a one-word label of positive, negative or neutral.

```python
requests = [
    Request(
        custom_id=f"classify-{i}",
        params=MessageCreateParamsNonStreaming(
            model="claude-haiku-5-5",
            max_tokens=1024,
            output_config={"effort": "low"},
            messages=[{
                "role": "user",
                "content": f"Classify as positive/negative/neutral (one word): {text}"
            }]
        )
    )
    for i, text in enumerate(items_to_classify)
]
```